The Binder Gauntlet developability reference, in Anthropic's anthropics/life-sciences repository, runs its hydrophobic-patch calculation and its SAP-like per-residue hydrophobic exposure score twice. One pass covers interface residues, those within 4–5 Å of the target in the complex, and the other covers the non-interface surface. The interface is allowed to be hydrophobic, while a large hydrophobic patch on the free surface is the aggregation and non-specificity flag. The reference also reports the interface hydrophobic fraction and notes that BindCraft keeps binder surface hydrophobicity below 35%.